Kwame, a security administrator, wants a person to sign off whenever the provider gives no answer about a shell command. He deploys Claude Desktop on third-party inference (3P) with Amazon Bedrock and wonders what happens today in that gap.

In Claude Desktop 19.39161.1 or later, a Claude tab session in **Manual** mode asks the inference provider to review shell commands. If a command comes back without a verdict, the `builtinToolPolicy` configuration key decides. Under the default, the command runs. Claude can still refuse it when the request's content prevented the review, for instance a request that was too long. To get the sign-off he wants, Kwame sets `Bash` to `"ask"` in `builtinToolPolicy`, and Claude then asks the user first. A command that the review flags is a different case: it doesn't run, and the user isn't asked.